**Q: I'm a founder, not an attorney. Am I right that the litigation-legal plugin is meant to stop me before something like sending a demand letter?**

Yes, it is set up to pause. For non-lawyers, the cold-start-interview skill (anthropics/claude-for-legal) has Claude say it will pause before steps with legal consequences: sending a demand, responding to a subpoena, issuing or releasing a legal hold, filing a brief, submitting a privilege log, designating documents in discovery, closing a matter, or accepting a settlement. It will ask whether you've reviewed with an attorney and prepare a short brief so that conversation is fast. The skill says this isn't a disclaimer. It reflects the difference between research, organization and structure, which the plugin is good at, and licensed legal judgment about your specific situation, which a tool can't give.